Priyanka runs cloud operations for a logistics company, and before a quarterly infrastructure review she wants one listing of which encryption keys and storage buckets a particular account uses with Claude on Google Cloud, broken out by region.

The Claude API's beta User Profiles Providers group has an endpoint for this, called "Get Google-Managed Data Controls." She sends a GET request with the user profile's ID filled into the path:

```
GET /v1/user_profiles/{user_profile_id}/providers/google/data_controls
```

The response covers that profile's encryption keys and storage buckets for Claude on Google Cloud's Agent Platform, and it includes the status of each region. Because keys, buckets and per-region status come back from the same call, Priyanka can build her review listing from it. The endpoint is part of the beta API.